**When a Zoom Windows app receives no screen share frames**

An app on the Zoom Meeting SDK for Windows will get no share data if it subscribes while nobody is sharing. The partner-built Zoom plugin's screen share capture guide (anthropics/knowledge-work-plugins) advises confirming that a participant is actually sharing, and placing the subscription after the share has begun instead of ahead of it. The guide files these two warnings among its common pitfalls, under the labels "No share data" and "Subscribe timing".